A developer building a bookkeeping assistant for small bakeries keeps hitting the same request. Owners upload a sales file and ask for monthly totals, a chart and a cleaned-up copy. Her current plan is to have Claude write a script, then run it on her own server and paste the output back.

The code execution tool in the Claude API covers this inside the conversation. It lets Claude run Bash commands and create, edit and manipulate files, including writing code, in a secure, sandboxed container. Claude can therefore analyze data, produce visualizations, do complex calculations and process uploaded files. With the Python SDK, she adds the tool to the request:

```python
client = anthropic.Anthropic()

response = client.messages.create(
    model="claude-opus-5-6",
    max_tokens=4096,
    messages=[
        {
            "role": "user",
            "content": "Use the code execution tool to calculate the mean and standard deviation of daily sales [120, 95, 143, 110]",
        }
    ],
    tools=[{"type": "code_execution_20250825", "name": "code_execution"}],
)
```